Half the rows in Kwame's report of new Claude Code add-ons have blank name and version columns. The rows for Anthropic's own catalog look complete, so he wonders whether his log parser is dropping fields.

The parser is fine. His report reads `claude_code.plugin_installed`, the OpenTelemetry event that Claude Code logs when a plugin finishes installing. For plugins from third-party marketplaces, Claude Code leaves three attributes off this event by default: `plugin.name`, `plugin.version` and `marketplace.name`, the marketplace the plugin was installed from. They are included only when this environment variable is set:

```bash
export OTEL_LOG_TOOL_DETAILS=1
```

After Kwame sets the variable on the machines that run Claude Code, third-party installs are logged with their plugin and marketplace names. Some version cells can still be empty, because `plugin.version` is sent only when the marketplace entry declares a version.